**Bash tool on Fable and Mythos models**

The bash tool, which lets Claude request shell commands that an application executes in its own session, works with the Fable and Mythos model families on Claude Platform. Three Fable models support it: `claude-fable-5-2`, `claude-fable-5-1` and `claude-fable-5`. Four Mythos models do too: `claude-mythos-5-2`, `claude-mythos-5-1`, `claude-mythos-5` and `claude-mythos-preview`. The tool's current version is `bash_20250124`.